**`companyAnnouncements` (Claude Code managed setting)**

`companyAnnouncements` displays messages to all Claude Code users in an organization. Its value is an array of strings. As part of managed settings, the centrally controlled configuration that user and project settings cannot override, it can be defined by a Claude Enterprise Owner or Primary Owner in the admin console or pushed to devices by IT in `managed-settings.json`. The message text below is illustrative.

```json
{
  "companyAnnouncements": [
    "Run /status to confirm you are signed in to the Enterprise organization."
  ]
}
```